**Avoiding a misleadingly cheap baseline**

A low bill from a lone frontier agent can be deceptive. Left to its own judgment, a frontier model (the Claude Cookbook orchestrator-pattern notebook defaults to `claude-fable-5-1`) is economical and consults one source for each fact, delivering less rigor than a team of workers that cross-checks. Comparing that run against a Claude Managed Agents (beta) orchestrator team says little. Give the lone agent the same `web_search` and `web_fetch` tools, and instruct it to confirm every fact through two independent fetches, look again when sources disagree, and flag the conflicts. The result is a rigor-matched solo control.